**Before clicking approve**

A theatre's stage manager tried out an AI tool from Anthropic and stopped the first time it asked to be allowed to do something. He did not understand what the request meant, and he was unwilling to say yes blindly.

The tool was Cowork, and Anthropic's webinar "Building your first workflow with Cowork" has a topic for this moment, titled "Permissions, demystified." It covers two points: what Cowork is asking for when it requests a permission, and what to look for before approving that request. The webinar is designed for brand new users and is led by Anthropic's Customer Success Team on multiple dates. Its 45 minutes include a live build-along of a personal weekly digest followed by Q&A, so the stage manager can bring his question about the permission request he met.